**Q: I've shipped plenty of Android apps but haven't touched the Zoom Meeting SDK. What should I assume about threading when its callbacks fire?**

Assume they are asynchronous. The Android Join/Start Pattern in the partner-built Zoom plugin, part of Anthropic's knowledge-work-plugins repository, states the guardrail this way: "Treat SDK callback thread behavior as asynchronous; avoid UI blocking." That is two instructions: handle the callbacks as asynchronous, and keep the user interface from being blocked. Callbacks appear twice in the pattern's attendee flow. The app verifies the init callback's success after initializing the SDK, and it subscribes to meeting status callbacks before the join call returns.